**Starting Claude in a particular folder**

Suppose sessions whose first repository is `acme/web` should begin in `services/api`. A Claude Code self-hosted runner (public beta, Team and Enterprise plans) on v2.1.330 or later accepts that as the mapping `acme/web=services/api`. The mapping applies only when the named repository comes first in the session, and it leaves the loading of settings, hooks and MCP servers unchanged. None is configured by default. Supply mappings with `--start-dir <owner>/<repo>=<folder>`, repeating the flag for more repositories, or separate them with commas in the variable:

```
SELF_HOSTED_RUNNER_START_DIR=acme/web=services/api
```